# Code review: a launcher script for a Claude Code Remote Control server

Remote Control lets claude.ai/code or the Claude mobile app drive a Claude Code session running on your own machine, and `claude remote-control` starts a server for such sessions. This pull request adds a launcher for it:

```bash
#!/bin/sh
cd ~/projects/storefront
claude remote-control --spawn worktree
```

**Comment 1: the flag covers one run.** The description says the script "sets the project default to `worktree`". Passing `--spawn <mode>` only selects a different spawn mode for that run. The mode saved for a project comes from a choice made in your own terminal. One such choice is your answer when `claude remote-control` asks `Spawn mode for this project:`, where `1` means `same-dir` and `2` means `worktree`.

**Comment 2: a keypress during this run is remembered.** The other way to set the saved mode is pressing `w` in the server's terminal, which switches a server running in `same-dir` or `worktree` mode to the other one. Claude Code keeps the mode you switched to, even on a run started with `--spawn same-dir` or `--spawn worktree`. If you launch this script and press `w`, the project's saved mode becomes `same-dir`.

**Comment 3: check the folder.** Switching with `w` requires a git repository or a `WorktreeCreate` hook, so confirm that `~/projects/storefront` has one of them before the README tells people to use the key.

**Comment 4: how to verify.** Run plain `claude remote-control` in the folder and read the startup output. A `Spawn mode` line containing `saved for this folder` means the server is starting in a mode saved earlier for this project.

Please reword the description to say that the script uses `worktree` for each run it launches.